A pull request can introduce references to Claude models that are not on the current public list. Catching those references in the changed files is the job of a Claude command kept in the anthropics/claude-cookbooks repository on GitHub. The command describes its purpose as "Validate Claude model usage against current public models", and its definition lives at `.claude/commands/model-check.md`.